**What exception classes does the `anthropic` Python package have, and how do they fit together?**

The Anthropic Python SDK defines its error hierarchy in `_exceptions.py`, and the repository's CLAUDE.md contributor guide describes it this way:

- `AnthropicError` is the root of the hierarchy.
- `APIStatusError` has one subclass per status, and it takes its `.type` from the response body.
- `APIConnectionError` and `APITimeoutError` cover transport failures.
- `RetryableError` has a special role, because raising it opts a request into the retry policy.

A status returned by the API therefore maps to an `APIStatusError` subclass, while a failure in transport is covered by one of the two transport classes.